To learn where a skill gets used, a Claude Enterprise organization can read the per-surface objects in each row of the Claude API's Get Skill Usage response, using a key with the `read:analytics` scope. Chat usage is in `chat_metrics`, Claude Code usage in `claude_code_metrics`, Cowork usage in `cowork_metrics` and Office Agent usage in `office_metrics`. Activity recorded while members had Chat and Cowork unified (Cowork's features inside claude.ai chat) turned on goes in `chat_cowork_unified_metrics`. A parser should allow for that fifth object being absent, because responses leave it out where the unified feature is not available.